While building a chart of daily plant results, a front-end engineer notices a value she could work out at display time and considers saving it back into the stored daily row for convenience.

The pulse day record contract in the claude-for-manufacturing plugin rules that out. The pulse day record is the row, one per site per production day, that step 3 of the `morning-plant-pulse` skill stores in the dashboard's database. The contract states: "The producer writes every field at emit time," from the report it has just computed. It adds: "Nothing on this record is added later by a reader."

Her chart code is a reader, as the dashboard's trend panel and week-over-week movers are, so it reads the row and adds nothing to it. Every value on the record comes from the pulse run's own report at the moment the run emits it.